`phone:read:list_call_logs` is a Zoom Phone granular OAuth scope that appears in three forms in the scopes reference of the Zoom plugin, a partner-built Claude plugin in anthropics/knowledge-work-plugins. Get account's call history and Get account's call logs list only `phone:read:list_call_logs:admin` or `phone:read:list_call_logs:master`. Four user endpoints (Get user's call history, Get user's call logs, Sync user's call history and Sync user's call logs) list those two and also the unsuffixed `phone:read:list_call_logs`, which has no `:admin` or `:master` ending.